# Timeline of a direct-cloud rollout of the Claude Office add-in

This sequence follows an organization that wants the Claude Office add-in to call its own cloud, using Anthropic's claude-for-msft-365-install plugin.

**First: the decision.** The organization chooses Vertex AI, Bedrock, or an LLM gateway as the service that the add-in will call in place of Anthropic's API. The admin tooling for this is "Claude for Office — Direct Cloud Setup", published in the GitHub repository anthropics/financial-services.

**Second: installation.** An administrator adds the marketplace, then installs the plugin from it:

```bash
claude plugin marketplace add anthropics/financial-services
claude plugin install claude-for-msft-365-install@claude-for-financial-services
```

**Third: setup.** Once inside the session, the administrator runs `/claude-for-msft-365-install:setup`.

**Later, if needed: a bootstrap endpoint.** Should users need their own MCP servers, skills, or dynamic config, the administrator hosts a bootstrap endpoint and points the add-in at it. Running `/claude-for-msft-365-install:bootstrap` in the session builds the endpoint. The marketplace command does not have to be repeated if the marketplace was already added.

**Later still: changes to the add-in.** Over time the administrator may replace the manifest (the add-in's XML file), reinstall the add-in, or switch between a sideloaded manifest and the store listing. None of these moves or deletes a user's stored data. The add-in's storage is keyed by the origin from which the add-in is served, not by its add-in ID, so the data stays where it was.